**Exporting an entire Claude organization's data**

To export the data of a whole organization on a Claude Team or Enterprise plan, the place to go is Organization settings > Data and privacy, and the person who does it is the Primary Owner. This organization-wide export takes the place of a personal one for that role. A Primary Owner who searches personal settings for an "Export data" button will not find it there.